The `upcoming_runs_at` array, returned inside the `schedule` of a Claude Managed Agents deployment object (ID prefix `depl_`, beta header `managed-agents-2026-04-01`), mirrors the configured cron schedule exactly. It helps confirm that an expression parsed as intended, but it does not guarantee when execution begins. To distribute load, the platform jitters each firing by up to 15% of the interval between runs, with that jitter floored at 5 seconds and capped at 9 minutes.